After participating steadily over 3 months and making meaningful contributions (code, spec text, reviews or documentation), a contributor to a Model Context Protocol (MCP) Working Group can be nominated by a Lead or by someone who already holds the tier. If 7 days pass with no objection from Leads, Core Maintainers or Lead Maintainers, all the conditions for becoming a WG Member are met. SEP-2149, created 2025-01-15 and now Final, defines this path, which also covers Interest Groups that choose to use the tier.